How can a developer of a property-management maintenance triage bot learn, before touching any setting, whether its Claude models will work once Amazon Bedrock stops allowing stored requests? Its AWS account is opted in to zero data retention (ZDR), and the next change is retention mode `none`.

For each model, in each region used, send the request under "Check a model's effective mode and allowed modes" in AWS's data retention guide. It exists only on the `bedrock-mantle` endpoint. The result is one of three:

| Result | Action |
| --- | --- |
| `allowed_modes` includes `none` | The account can use the model with ZDR. |
| `allowed_modes` lacks `none` | Keep the current mode and contact the Anthropic account team. |
| Model isn't found | Test it after setting the mode. |

If the account or project serves Claude Fable, don't change the mode at all, since `none` can block it. Contact the account team.